Two engineers on an escape-room design tool disagree about Microsoft Foundry. One counts nine models that can summarize old brainstorming while keeping recent reasoning valid, and the other counts four.

Both are reading real lists. The feature is compaction and preserved thinking, in beta on the Messages API, where the API writes the summary and thinking blocks in kept turns can stay valid. Microsoft Foundry has a separate list for each hosting option.

Microsoft Foundry (hosted on Anthropic) matches the Claude API: Claude Fable 5.2 and 5.1, Claude Mythos 5.2 and 5.1, Claude Opus 5.6 and 5.5, Claude Sonnet 5.6 and 5.5, and Claude Haiku 5.5. Microsoft Foundry (hosted on Azure) covers only Claude Haiku 5.5, Claude Sonnet 5.5, Claude Sonnet 5.6 and Claude Opus 5.5.

The hosting option has to be settled before the model. The beta header is `compact-2026-09-04`.